**Worked Example: Planning the Next Offer with Poptin in Claude**

Suppose the owner of a small online shop uses Poptin and has added the plugin "Email Marketing & Pop Ups - Poptin" to Claude. She wants to plan a new promotion. The steps below follow the capabilities that the plugin's marketplace listing claims.

1. **Look at past results.** She asks which campaigns got the most clicks and how her popup conversion rates compare by device. Performance review belongs to the analyze-poptin-performance skill, which uses her connected Poptin account for both popups and email campaigns. The click results inform her choice of offer.

2. **Check what already exists.** That skill can also inspect her saved segments, meaning groups of subscribers, and list her contact-property definitions.

3. **Build the audience.** She asks for a segment based on subscriber activity. The manage-poptin-audiences skill creates, previews, updates and manages segments through Poptin MCP, and does the same for contact properties and subscription topics. It is intended for organizing an audience, so she would not use it to import contacts in bulk or to send the campaign.

4. **Tidy the popups.** If an existing popup or form promotes an older offer, she can pause it and resume it later.

5. **Prepare the email.** She drafts the promotional email, picks an email template, and previews exactly who can receive the campaign. A newsletter could be drafted the same way.

6. **Approve.** The listing has the user approving each send or schedule, so the last step is her decision to send the campaign or schedule it.